**First time handling the `screenshot` action. What do I actually send back to Claude?**

Send an image block holding a base64-encoded PNG or JPEG, inside the `tool_result` for that call. With `computer_toolset_20260801`, a PNG result looks like this:

```json
{
  "type": "tool_result",
  "tool_use_id": "toolu_01A09q90qw90lq917835lq9",
  "toolset_name": "computer",
  "content": [
    {
      "type": "image",
      "source": {"type": "base64", "media_type": "image/png", "data": "<base64 data>"}
    }
  ]
}
```

Two habits are worth adding for the computer use tool. Include relevant metadata, such as a timestamp or the display state, and consider compressing large screenshots to improve performance. The image must already fit the model's image size limits when you return it.